**Writing the tool call yourself (Claude API, preserved thinking)**

Writing the tool call yourself delivers a file's text to Claude as a tool result. Declare a file-reading tool on the first request, or add it later in a system message, and have your code answer Claude's calls to it. After the next user message, append an assistant `tool_use` and, directly after it, a user `tool_result` with the matching ID. Both stay in place, and each new file version gets a new pair with a new `id`.

```json
[
  { "role": "user", "content": "Run the tests again." },
  {
    "role": "assistant",
    "content": [
      {
        "type": "tool_use",
        "id": "toolu_app_agents_md_1",
        "name": "read_file",
        "input": { "path": "AGENTS.md" }
      }
    ]
  },
  {
    "role": "user",
    "content": [
      {
        "type": "tool_result",
        "tool_use_id": "toolu_app_agents_md_1",
        "content": "The file's text"
      }
    ]
  }
]
```